**In the Claude Code terminal I press Ctrl+B when a long command is blocking things. Is there a programmatic version for my SDK app?**

There is. The TypeScript Agent SDK's `Query` object has `backgroundTasks(toolUseId?)`, which does the same thing as Ctrl+B in the interactive terminal: it moves the running Bash commands and subagents that the turn is waiting on to the background.

The optional argument sets the scope. Pass the `toolUseId` of a tool call to background only the Bash command or subagent that call started. Omit it to background every foreground task.

```typescript
const q = query({ prompt: messageStream });

await q.backgroundTasks(toolUseId); // one task
await q.backgroundTasks();          // all foreground tasks
```

You need TypeScript SDK v0.2.139 or later, and the promise rejects if background tasks are disabled for the session.